Tier 2 and Tier 4 are two of the four contract tiers used by integration-management, the post-closing M&A skill in Anthropic's claude-for-legal corporate-legal plugin. Tier 2 ("Material, consent required") covers material contracts that have an assignment restriction but do not appear in the purchase agreement's Required Consents schedule, and the recommended timeline is to obtain consent within Day 90. Tier 4 ("Auto-assign / no action") covers contracts that assign automatically or by an affiliate/successor provision. Those are tracked only, with no outreach needed.